A game studio has an agent on Claude Opus 5.6 rebuilding its leaderboard backend. Some sixty cached turns in, a reviewer spots SQL assembled from strings and wants the practice stopped for the rest of the session.

Putting the rule into the top-level `system` field would make the Messages API reprocess the entire history, since that field comes before every message in the prompt cache's hashed prefix. Long agentic sessions that pick up a new policy or persona are a good match for a mid-conversation system message: an entry with the role `"system"` added at the end of `messages`.

```json
{"role": "system", "content": "From now on, write all SQL as parameterized queries."}
```

The rule applies from that position onward with system-level priority, and the sixty earlier turns still come from cache. On Amazon Bedrock's `bedrock-runtime`, the feature works through InvokeModel only, not Converse.